**Last week I had Claude go over my spending using my linked accounts in Personal Finance. Now it can't find that conversation when I ask about it, and it doesn't seem to remember it. Bug?**

That's intended behavior. As soon as Claude has used your linked accounts in Personal Finance within a chat, it's designed to treat that chat differently in two ways. It doesn't save anything from the chat to memory, and it doesn't search the chat later when you ask about previous conversations.

The memory exclusion covers anything from that chat, so don't count on other details you mentioned there carrying over into new conversations.